Remote sessions in the Compliance API, available to Claude Enterprise organizations, are held by Anthropic with no default retention period. Local sessions, the ones that run on users' machines, are held by Anthropic too but follow a defined schedule. The default is 6 years. An organization's custom conversation retention period replaces that default when a finite period is set. Organizations with HIPAA readiness enabled keep local sessions for 30 days.